**Q: My audit dashboard shows names for newly created custom roles but blanks for deleted ones. Am I parsing the Claude activity feed wrong?**

Your parsing is probably fine, because the two activities have different fields. In the Claude Compliance API feed, `GET /v1/compliance/activities`, `rbac_role_created` is logged when an admin creates an RBAC (role-based access control) custom role, and it carries both `role_id` (the new role's tagged ID) and `role_name`. When an admin deletes a custom role, the `rbac_role_deleted` activity gives you the tagged `role_id` of the deleted role but has no `role_name` field. To label deletions on the dashboard, match the deleted `role_id` against the `rbac_role_created` record with the same ID and use the name recorded at creation.